# Design note: Claude Code setup for a web team

**Purpose.** This note records the Claude Code choices for a team that builds a web frontend, with the reason for each.

**Model: Opus with thinking.** We follow the Claude Code team's recommendation to use it for everything. The trade-off is known: Opus is the larger and slower model next to Sonnet. The Claude Code team's reasoning is that less steering plus better tool use almost always makes it faster in the end than a smaller model.

**Effort level: chosen by each developer.** The `/effort` command offers low, medium, high, xhigh, max and auto. Low spends fewer tokens and runs faster, high spends more tokens for more intelligence, and auto leaves the choice to Claude on each request.

**Browser access: always available for web work.** Claude needs a browser so that it can iterate until a page looks right. Developers have two routes:

- Those who run Claude Code in the CLI or VS Code install the Claude Code Chrome extension, offered for Chrome or Edge at code.claude.com/docs/en/chrome. The Claude Code team uses it every time they touch web code.
- Those who prefer the Claude Desktop app use its bundled ability to start and test web servers automatically in a built-in browser. The extension route gives a similar setup outside the app.

**Output style for new hires.** People still learning the codebase enable the "Explanatory" or "Learning" output style in `/config`. With either style on, Claude states the reasoning behind its changes.